**The `environment_variable` type: the non-MCP credential in a vault**

`environment_variable` names the vault credential type in Claude Managed Agents (beta) that sits alongside the MCP credentials. Its job is to supply a secret to outbound requests: the credential is substituted into those requests at egress, the point where they go out. Like every credential, it is one secret stored inside a vault, Anthropic manages it on the developer's behalf, and a session is given the vault through `vault_ids`.